A nightly reconciliation script at a board-game publisher raises a flag every time its rulebook-editing agents finish: the per-helper costs, added together, never match the figure for the whole job.

The script is testing an equality that Claude Managed Agents (beta) doesn't hold to. In a multiagent session, each agent works in its own thread, and a thread's optional `usage` can report a `list_cost`. Those per-thread `usage.list_cost` figures do not sum to the session total, for two reasons. The session figure additionally includes session running time, and each figure is rounded independently.

The session-level `usage.list_cost` is authoritative, so that is the number the publisher should book as the job's cost. The developer removes the equality check and keeps the thread figures only as a rough view of which helper consumed the most.